**Writing the cancel message by hand**

A student is implementing a small Model Context Protocol (MCP) client from scratch for a course project, assembling the JSON herself. She knows the client can withdraw a request it has sent, but she does not know which fields the message needs.

In MCP version 2026-07-28 the message is a `CancelledNotification`, and it has three fields: `jsonrpc` set to `"2.0"`, `method` set to `"notifications/cancelled"`, and a required `params` object of type `CancelledNotificationParams`.

```json
{
  "jsonrpc": "2.0",
  "method": "notifications/cancelled",
  "params": {
    "requestId": "123",
    "reason": "User requested cancellation"
  }
}
```

There is no top-level `id`; the ID of the request being cancelled goes in `params.requestId`, and it MUST correspond to a request the client previously issued. The `reason` string is optional and MAY be logged or presented to the user.